**Auto-fill prompt of the tres-recon-gaps dashboard**

The Auto-fill prompt is what the "⟳ Auto-fill" button places on the clipboard in the tres-recon-gaps dashboard, the reconciliation gap page of the TRES Finance plugin for Claude Code. It is a self-contained one-liner that asks Claude to create a gap-fill rule with a daily interval. The user pastes it into the Claude chat and Claude handles the rest. The template reads:

```
Please create an auto gap-fill rule for wallet "<name>" (<short-address>), asset <symbol> on <platform>, with a daily interval.
```